**Q: I swapped in a fresh access token on my MCP OAuth vault credential through the Claude API, and assumed the expiry would reset by itself. Does it?**

No. On the beta Update a Credential endpoint (`POST /v1/vaults/{vault_id}/credentials/{credential_id}`), leaving `expires_at` out of the `auth` object keeps the stored expiry. A new `access_token` sent alone therefore inherits the old token's expiry time. Send the two fields together:

```json
{
  "auth": {
    "type": "mcp_oauth",
    "access_token": "NEW_ACCESS_TOKEN",
    "expires_at": "2030-01-01T00:00:00Z"
  }
}
```

The `expires_at` field states when the credential's access token expires. It is written as an RFC 3339 date-time, and the value must be in the future. The date above is only an illustration, so use your token's real expiry.